Grace is the Organization Owner for a health plan's Claude Enterprise account. Her clinical review team has edited a downloaded package for prior authorization work and asked her to make it available. She would like to know which settings to confirm before she uploads anything.

The package is the Prior Auth Review sample skill, and on a Claude Team or Enterprise plan an Organization Owner has two switches to check first. Grace opens Organization settings in Claude.ai, searches for "Skills" and clicks the first result. There she makes sure that the switch for skills and the switch for code execution are both turned on. With both enabled, she opens her organization's skills and plugins, selects the add button at the top, and uploads the skill zip file. The skill should have been reviewed thoroughly and adjusted to the organization's workflows before this point.